Per-message effort is a beta feature that changes Claude's effort setting in the middle of a conversation. In an InvokeModel request on Amazon Bedrock's `bedrock-runtime` endpoint, a message with `role: "system"` sets `output_config.effort` to the new level. Two conditions must both hold: the request sends the `mid-conversation-output-config-2026-07-01` beta, and the model is one that supports per-message effort on `bedrock-runtime`.